**How to show Claude's reasoning to users with the Messages API in Python**

Thinking is the work Claude does on a problem before it writes an answer. It comes back in thinking blocks, and by default those blocks carry no readable text. To get a readable summary in each one, add `"display": "summarized"` to the `thinking` parameter. A summary serves two purposes: letting users see how Claude reasoned, and helping you debug a prompt.

```python
client = anthropic.Anthropic()

prompt = (
    "A $120 jacket is 25% off, and I have a $15 coupon. Sales "
    "tax is 8%. Which should the store apply first for the "
    "lowest total, and what do I pay?"
)

response = client.messages.create(
    model="claude-opus-5-6",
    max_tokens=16000,
    thinking={"type": "adaptive", "display": "summarized"},
    messages=[{"role": "user", "content": prompt}],
)

for block in response.content:
    match block.type:
        case "thinking":
            print(f"Thinking: {block.thinking}\n")
        case "text":
            print(f"Answer: {block.text}")
```

The loop checks `block.type` for every item in `response.content`. A `"thinking"` block exposes its summary as `block.thinking`, and a `"text"` block exposes the answer as `block.text`.

Turning the summary on doesn't change the bill. Every thinking token is charged as an output token whether it is visible or hidden, so hiding the summary saves nothing and showing it adds nothing.

Summaries can also be displayed in a stream. Plan the interface around the timing, though: with Claude Opus 5.6 and Claude Sonnet 5.6, the summary shows up only once the reasoning has finished. If the goal is a short status line on screen during the time Claude is still thinking, use thinking titles for that job.